`allowed_hosts` rejects several kinds of entry in the Claude Tag API (beta, Claude Enterprise only): IP addresses, names without a dot, hosts that include a scheme or port, a lone `*`, wildcards spanning unrelated owners such as `*.com` or `*.github.io`, and hosts no credential can reach, including Anthropic's own. It also rejects any host or wildcard that overlaps a block entry for port 443 in any of your Bundles, even one limited to certain methods or paths. `path_prefixes` rejects `/` by itself and anything lacking a leading `/`.